**The `anthropic-user-profile-id` header on token counting requests**

The `anthropic-user-profile-id` header names the end customer that a Claude API request is made for, and it is sent on token counting requests the same way as on Messages requests:

```text
anthropic-user-profile-id: uprof_011CZkZCu8hGbp5mYRQgUmz9
```

For a conversation that runs under a `passthrough` user profile (one created with `access_type` set to `passthrough`), the counting request should carry that conversation's ID. With another ID or none, the count can leave out the conversation's earlier thinking blocks.